**Shouldn't the MCP tunnel carry my browser's login traffic too?**

*Our SSO page at `https://sso.example.corp/authorize` is corporate-only. I'm at home, off the network, and assumed the Claude Enterprise tunnel would get me there for the test.*

It won't. An OAuth sign-in has two callers. Claude calls the metadata, the token endpoint and any dynamic client registration endpoint, and those can sit on a tunnel hostname. The authorization endpoint, which is the sign-in URL, is called by the member's browser. A tunnel hostname accepts connections only from Claude, so a browser can't load it.

Run the test from a device that can reach the authorization endpoint. That endpoint must be either public or on a corporate network that the device is on, so in your case the device has to be on the corporate network.